The time at which an Anthropic plugin marketplace last finished a synchronization attempt is available in RFC 3339 format, and failed attempts count as well as successful ones. Two cases differ: a repository marketplace that has never been synchronized reports its creation time, and a marketplace not synchronized from a repository reports null. The Anthropic Terraform provider exposes this timestamp as `last_sync_ended_at` on its `anthropic_beta_plugin_marketplace` data source.

```hcl
data "anthropic_beta_plugin_marketplace" "repo" {
  marketplace_id = "marketplace_..."
}

output "last_attempt_finished" {
  value = data.anthropic_beta_plugin_marketplace.repo.last_sync_ended_at
}
```